An Access Transparency transparency log, which Anthropic maintains in beta for each organization that has the feature enabled, holds two kinds of events: `anthropic_access` and `cmek_preserve`. The record is append-only and cryptographically signed. Every event of those types that is recorded for the organization after the log was created is appended to it, and the organization reads the result through the Compliance API.